**Q: I'm going through the Adobe Customer Journey Analytics plugin for Claude before we add it, and I keep seeing tool names that start with "describe". Which ones are there exactly?**

There are seven, out of the 24 tools on the plugin's Claude marketplace listing:

- `describe_Cja`
- `describe_Dimension`
- `describe_Metric`
- `describe_Project`
- `describe_Audience`
- `describe_Segment`
- `describe_Calculated_Metric`

Note the spelling of the last one. It has an underscore between "Calculated" and "Metric", whereas the same plugin's `find_CalculatedMetrics` and `upsert_CalculatedMetric` run the two words together.